**Viewers running queries on an editor's connector access**

A colleague with no access to a data source can still see results from a Claude Data artifact if an editor lets viewers in the organization run its queries through the editor's connector access. Admins find this under "Data" as "Live sharing". Being switched on is no guarantee that it works, since organization-wide zero data retention or Access Transparency may block it. The Compliance API's Get effective organization settings endpoint reports the switch as the boolean `claude_data_live_sharing_enabled`.